"Learn to work agentically" is the fourth part of the Claude Academy course AI Fluency for Scientists (beta). It begins from a limit of chat: you direct every step, so the AI saves you time only while you are there. It teaches how to hand over a whole workflow and how to know whether the result can be trusted. Learners finish with a tested skill that does part of their work their way and an agent that reports on their field every week.